Field technicians at a solar installer reach Claude from phones, shared tablets and their own laptops. The company's developer wrote a small local proxy that vets outgoing prompts, but he has managed to install it on only the office desktops.

For a Claude Enterprise organization, Inference hooks remove the installation problem. The hook runs on Anthropic's servers, after a request leaves the client and before the model runs. It therefore applies to every governed request uniformly, across all Claude products in the organization, and nothing is installed or deployed on user devices. The developer moves the vetting logic into an AI security server, an HTTPS service that returns an allow or deny verdict for each request. Uploads have narrower coverage: file checks, which are in beta, also run on Anthropic's servers but cover only some uploads on claude.ai.